**Q: We deploy to both Claude Platform on AWS and Claude Models on Google Cloud (Anthropic managed). Will I need two different ways of tagging a request with the end customer it belongs to?**

No, the ID travels the same way on both. The tag you mean is the user profile ID, which attributes a request to an end customer. Claude Platform on AWS and Claude Models on Google Cloud (Anthropic managed) each expect it in the `anthropic-user-profile-id` header:

```
anthropic-user-profile-id: uprof_011CZkZCu8hGbp5mYRQgUmz9
```

With an Anthropic SDK, you pass the ID through the SDK's user profile argument and the header gets set for you. Don't extend this to Amazon Bedrock, which doesn't read that header and needs a `user_profile_id` field in the request body.